Only one frontmatter field is called for when first writing a Claude Code slash command: `description`. Others join it as needed, for instance `allowed-tools` to restrict tool access, and `argument-hint` records the arguments. A fuller block then resembles:

```markdown
---
description: Brief description
argument-hint: [arg1] [arg2]
allowed-tools: Read, Bash(git:*)
---
```

This start-minimal advice is step three, "Add frontmatter", in the workflow of the plugin-dev command-development skill from anthropics/claude-plugins-official.